**How to Complete the Practice Articulation Workbook**

The Practice Articulation Workbook is the exercise for the Description and Discernment lesson in Claude Academy's "AI Fluency for Creative Work" course. Its three stages match the three abilities the lesson sets out to teach: describing your practice, converting the description into explicit standards that can evaluate your work or an AI's, and testing those standards on your own past work.

1. **Describe.** Put your practice into words across three areas: what you make, how you make it, and how you work. The course calls these layers Product, Process, and Performance.

2. **Convert.** Turn each description into standards. The bar is that a peer could apply them to work that is not yours, so a standard that only makes sense to you needs rewriting. For the Process layer, write standards for individual steps rather than for the process as a whole. Step-level standards are what allow you to judge whether AI, used at a particular step, served the work or undermined it.

3. **Calibrate.** Take one of your older pieces and evaluate it with the standards you wrote. You are checking whether they can really distinguish adequate work from excellent work.

After the workbook, the lesson offers two reflection prompts. One asks which layer was hardest to articulate, and why. The other asks what surprised you in your honest process map. Both depend on having described the process you actually follow.